**Making a nightly review react to new pull requests, from the terminal**

Bea does nearly all her work in a terminal. Her nightly automated code review is useful, but authors wait until morning for feedback. She wants it to run also when a pull request opens, without clicking through a settings dialog.

Her review is a Claude Code cloud scheduled task (formerly a routine, in research preview), and the CLI can attach a GitHub trigger to an existing task in Claude Code v2.1.225 or later. She first installs the Claude GitHub App on the repository from https://github.com/apps/claude. Then she asks Claude in a CLI session:

```text
/schedule add a GitHub trigger to my nightly review for pull requests opened in acme/webapp
```

When Claude adds the trigger, it replies with a link to the task that the trigger fires. A task can combine triggers, so the review runs both nightly and on newly opened pull requests.